`anthropic.BetaManagedAgentsSessionAsyncToolsParamsUnion` is the Go type of the `AsyncTools` field in `anthropic.BetaSessionNewParams`. Setting its `OfEnabled` variant to a pointer to `anthropic.BetaManagedAgentsSessionAsyncToolsEnabledParams{}` switches async tools on for the Claude Managed Agents session being created.

```go
AsyncTools: anthropic.BetaManagedAgentsSessionAsyncToolsParamsUnion{
    OfEnabled: &anthropic.BetaManagedAgentsSessionAsyncToolsEnabledParams{},
},
```

The setting travels with the call to `client.Beta.Sessions.New`.